# Worked Example: Scopes for a Queue Setup Tool

Suppose a developer is building a tool that creates Zoom Contact Center queues and staffs them. The scope for each call comes from the granular OAuth scopes reference in the partner-built Zoom plugin for Claude (`anthropics/knowledge-work-plugins`), which matches Zoom API endpoints to OAuth scope strings.

The tool first checks what exists. It lists queues with `contact_center:read:list_queues:admin` and queue templates with `contact_center:read:queue:admin`, the scope that also gets a queue and lists its scheduled callbacks availability. One scope, `contact_center:write:queue:admin`, then handles creating a single queue, batch creating queues with a template and scheduling a callback.

Staffing comes next. Agents are assigned, updated and unassigned through the write, update and delete actions on `queue_agent`, and listed with `contact_center:read:list_queue_agents:admin`. Teams are added with `contact_center:write:queue_team:admin`, and `contact_center:delete:queue_team:admin` unassigns one or several. For supervisors, the reference gives `contact_center:delete:queue_supervisor:admin` whether the call assigns, lists or unassigns them.

The tool also attaches dispositions. The assignment scope is printed with a space, `contact_center:write:queue disposition:admin`; listing uses `contact_center:read:list_dispositions:admin` and unassigning uses `contact_center:delete:queue_disposition:admin`. Disposition sets are listed with `contact_center:read:list_disposition_sets:admin` and use write and delete on `queue_disposition_set` for assignment and removal.

Last, the tool grants inbox access:

```
contact_center:read:list_inbox_queues:admin
contact_center:write:inbox_queue:admin
contact_center:delete:inbox_queue:admin
contact_center:read:inbox_user:admin
contact_center:write:inbox_user:admin
contact_center:delete:inbox_user:admin
```

The first three read, assign and remove access for queues; the last three read, assign and unassign access for users.